**Decision guide: fix a Claude API connection error yourself, or contact Support?**

*Where should you look first?* Start with your own setup. When the Claude API returns an API connection error, the issue is usually on the user's side, and it may involve a firewall, the network, or a VPN (virtual private network, a service that routes traffic through another network).

*Is a VPN active on the machine that sends the request?* If so, stop using it and run the request again. One of Anthropic's recommended steps for this error is to ensure that no VPN is in use while the request runs.

*No VPN, and the error is still there?* The firewall and the network are the other two likely causes, so examine those next.

*Do you need further assistance?* Anthropic's Support team can be reached in two ways. Choose according to where you are:

| Where you are | What to click | Position on the screen |
|---|---|---|
| Claude Help Center | The message icon | Bottom right |
| Your Claude Console account | Your initials, then "Get help" | Lower left corner (the initials) |

Both routes lead to the same Support team. Note that the positions are on opposite sides: the Help Center's message icon sits at the bottom right, while the initials in Claude Console are at the lower left.